A drop of 385 tokens per request comes with changing from Claude Opus 4.7 to Claude Opus 4.8 when a Claude API request provides at least one tool and `tool_choice` is `auto` or `none`: 675 becomes 290. Under `any` or `tool`, the drop is 394 tokens, from 804 to 410. What shrinks is the tool use system prompt, the prompt that the API includes automatically so the model can use tools. Among listed models, Claude Opus 4.7 has the largest counts in both cases.